**The last check on requests from a provider's browser**

Ask what the browser's network can reach when you point Claude at a browser run by a hosting provider. The provider decides both outbound access and how the host is isolated, and your own egress policy stops applying once the browser lives on its side. With the beta browser toolset in the Claude Python and TypeScript SDKs, only one check on the browser's requests remains yours in that arrangement: the driver's request hook.